**Shortest Java snippet that sends Claude one question, please. Do I hand-build a list of role/content maps?**

You don't need maps. The Anthropic Java SDK has a builder for Messages API parameters, and its `addUserMessage` method takes the user's text as a string. Chain the model, the token limit and the message on `MessageCreateParams.builder()`, finish with `build()`, and hand the result to `client.messages().create(...)`:

```java
var client = AnthropicOkHttpClient.fromEnv();

var params = MessageCreateParams.builder()
    .model(Model.CLAUDE_OPUS_5_6)
    .maxTokens(1000)
    .addUserMessage("Suggest three names for a hiking club.")
    .build();

Message message = client.messages().create(params);
```

`Model.CLAUDE_OPUS_5_6` selects the `claude-opus-5-6` model, and `maxTokens(1000)` is the Java spelling of `max_tokens`. What comes back is a `Message` object holding Claude's reply.